**Keeping a preferred Claude Code model on macOS with zsh**

Mac users on zsh who want Claude Code to start on the same model in every future terminal session can save that choice in their shell config. Two commands handle the edit: one appends an export of the `ANTHROPIC_MODEL` environment variable to `~/.zshrc`, and the other applies the change. For Sonnet 5.5 they look like this:

```bash
echo 'export ANTHROPIC_MODEL="claude-sonnet-5-5"' >> ~/.zshrc
source ~/.zshrc
```

Finish by fully closing and reopening the terminal, then launching `claude`.